Writing a camping-gear recommender in Python, a developer is unsure how the call that summarizes old chat should differ from the calls that answer shoppers. Anthropic's Python example of background compaction, a Claude API beta on select models where the summary is written while the conversation continues, offers a side-by-side reference.

Both kinds of call use `client.beta.messages.create`. They share the model `claude-opus-5-6`, the same `system` prompt, and `betas=["compact-2026-09-04"]`, so ordinary turns carry the beta too. Two settings differ. Conversation turns set `max_tokens=8192`, whereas the compaction request sets `max_tokens=16000`. Only the compaction request passes `compaction={"type": "summarize"}`.

```python
shared = dict(model="claude-opus-5-6", system=SYSTEM, betas=["compact-2026-09-04"])

response = client.beta.messages.create(**shared, max_tokens=8192, messages=history)
pending = executor.submit(
    client.beta.messages.create,
    **shared,
    max_tokens=16000,
    messages=history.copy(),
    compaction={"type": "summarize"},
)
```